**Q: Claude Science stops for my approval at nearly every step, and I can't babysit a long analysis. Can it ask less?**

Yes. In the message box, open the permission setting and select **Auto**. From then on, Claude continues working without pausing to ask about each step, and automated safety checks run before it takes most actions.

Not everyone using Claude Science (beta) has this setting yet. If your message box displays **Chat** and **Cowork** as separate options, **Auto** isn't available to you for now. The Claude Help Center article "Claude Cowork and chat are one Claude" explains it.